**Q: Quick check: the AWS Startups Solution Architecture plugin handles tenant isolation in application code, right?**

No. The Claude marketplace listing for the AWS Startups Solution Architecture plugin puts the enforcement in IAM, describing the problem as "Multi-tenant SaaS isolation enforced in IAM rather than application code." Isolation here means keeping one tenant of a shared SaaS product from reaching another tenant's data. That is one of two example problems the listing's opening description names. The second is running a judgment agent inside a CI path, and the listing's example of a judgment agent is an LLM reviewer.